While building a real-estate listing generator in PHP, a developer wants to give one Claude call an optional setting. Out of habit from older libraries, she starts counting argument positions to work out where the value belongs.

The Anthropic PHP SDK doesn't expect that. It specifies optional arguments with named parameters, written `name: value` in the call, and every parameter that has a default value must be set by name. She labels each argument instead:

```php
use Anthropic\Messages\Model;
use Anthropic\RequestOptions;

$result = $client->messages->create(
    maxTokens: 1024,
    messages: [['role' => 'user', 'content' => 'Describe a two-bedroom flat']],
    model: Model::CLAUDE_OPUS_5_6,
    requestOptions: RequestOptions::with(maxRetries: 5),
);
```

Here `$client` is the SDK's `Client` object, and `requestOptions` carries a per-request retry setting. The same style appears inside `RequestOptions::with(...)`, where `maxRetries` is also given by name. The SDK runs on PHP 8.1.0 or higher.